Everything mounted cleanly on launch day. Weeks later, Yuki rotated the OIDC client secret in AWS Secrets Manager and found that the new value wasn't being picked up for her pods on Amazon EKS. She had trimmed the secrets policy down to a single action.

Her pods run Claude apps gateway, the private endpoint that Claude Code developers sign in to, and mount secrets through the Secrets Store CSI driver's AWS provider. That provider needs both `GetSecretValue` and `DescribeSecret`. It calls `DescribeSecret` when it reconciles rotated secrets, so a grant with only `GetSecretValue` mounts on the first deploy but stops picking up rotations. Yuki restores `DescribeSecret` to the `claude-gateway-secrets-read` policy attached to the role of the `gateway` service account. The setup follows the gateway's AWS example, which isn't a supported production deployment.